Two colleagues on a birdwatching identification app disagree about how to pull Claude's reasoning out of a reply. One wants streams; the other wants an `if` check followed by a plain object.

The Claude API Java SDK supports both styles for narrowing a `ContentBlock`, one piece of a response's content, to its specific variant.

The first uses accessors that return `Optional<T>`, namely `.thinking()` and `.text()`, followed by `.ifPresent(...)` or `.stream().flatMap(...)`:

```java
response.content().stream()
    .flatMap(block -> block.thinking().stream())
    .forEach(t -> System.out.println(t.thinking()));
```

The second uses a boolean test paired with an unwrap, such as `isThinking()` and `asThinking()`:

```java
for (ContentBlock block : response.content()) {
    if (block.isThinking()) {
        System.out.println(block.asThinking().thinking());
    }
}
```

The check in the second style matters: `asThinking()` throws when called on a block of another variant, such as a text block.